The payload of the Zoom Meeting SDK signature (a JWT) has six fields in the Pattern 3 example of the partner-built Zoom plugin in anthropics/knowledge-work-plugins. `sdkKey` is read from `ZOOM_SDK_KEY`. `mn` is the meeting number with every non-digit character stripped. `role` is parsed as an integer, where 0 means participant and 1 means host. The time fields `iat`, `exp` and `tokenExp` complete the object.

```javascript
const payload = {
  sdkKey: process.env.ZOOM_SDK_KEY,
  mn: String(meetingNumber).replace(/\D/g, ''),
  role: parseInt(role, 10), // 0 = participant, 1 = host
  iat,
  exp,
  tokenExp: exp
};
```